# Design note: separate hosts for the MCP server and the authorization server

**Layout.** The MCP server runs at `mcp.example.com` and is used as a connector in Claude on claude.ai and the desktop app. A hosted identity provider acts as the authorization server, with issuer host `auth.example.com`.

**Both hosts take part in discovery.** Claude first reads protected resource metadata from the MCP server. It then makes a second round of requests to the host listed in `authorization_servers`. If the identity host sits behind a different CDN or web application firewall, it too must be reachable from Anthropic's egress (outbound) range.

**One authorization metadata path is enough.** Most hosted providers, including Auth0, Okta, Microsoft Entra, Keycloak, and Supabase Auth, serve only `/.well-known/openid-configuration`. Claude handles this by trying the RFC 8414 path `/.well-known/oauth-authorization-server` first and falling back to the OpenID Connect Discovery 1.0 path. We treat a `404` on one as expected when the other returns `200`.

**A client identity must be available.** The metadata that resolves should advertise a `registration_endpoint` (RFC 7591 dynamic client registration) or `"client_id_metadata_document_supported": true` (Client ID Metadata Documents). Failing both, we use a pre-registered client. Having none of the three breaks discovery.

**The edge is a risk.** A proxy or hosting platform can drop or rename the `WWW-Authenticate` header, or return `403` on `/.well-known/` paths before the application is reached.

**Verification.** We test the deployed edge from a public network, never from a tool inside the platform, and split the requests by host:

```bash
curl -i https://mcp.example.com/.well-known/oauth-protected-resource
curl -i https://auth.example.com/.well-known/oauth-authorization-server
curl -i https://auth.example.com/.well-known/openid-configuration
```

The first request should return `200` with valid JSON.